The order system at a commercial print shop is a Maven project written in Java. Its maintainer wants an AI agent to check job tickets for missing paper sizes and quantities, and he was about to hand-write HTTP requests because he didn't know which library to pull in.

Anthropic's Java SDK covers Claude Managed Agents. The artifact is `com.anthropic:anthropic-java`, shown here at version 3.24.0:

```xml
<dependency>
    <groupId>com.anthropic</groupId>
    <artifactId>anthropic-java</artifactId>
    <version>3.24.0</version>
</dependency>
```

With the dependency in place, he builds a client from the `com.anthropic.client.okhttp` package:

```java
import com.anthropic.client.okhttp.AnthropicOkHttpClient;

var client = AnthropicOkHttpClient.fromEnv();
```

`fromEnv()` resolves credentials from the environment, so the code contains no key. Managed Agents calls hang off the client's beta namespace: `client.beta().agents()`, `client.beta().environments()` and `client.beta().sessions()`. An agent has to be created before any session can start.